**Q: Our app was happy on Claude Sonnet 4.6 at `high`. After switching to Claude Sonnet 5, do we have to stay at `high` for similar results?**

Not necessarily. On Claude Sonnet 5, `medium` effort is comparable to Claude Sonnet 4.6 at `high` effort. It is also the cost-saving step-down from Claude Sonnet 5's default of `high`, so it's the natural level to try first. Effort controls how many tokens the model spends, and because `medium` isn't the default you must set it. In Python, add this to `client.messages.create`:

```python
output_config={"effort": "medium"}
```

Below that is `low`, intended for high-volume or latency-sensitive workloads. On Claude Sonnet 5 it suits chat and non-coding use cases where faster turnaround is the priority.